**Choosing how to automate a Claude Code job**

Where the work has to run decides which Claude Code option fits. If a repeating job can run on Anthropic's infrastructure and you want nothing to host, use a cloud scheduled task, the research-preview feature once known as routines. When data has to pass through your own pipeline and scripts, run headless mode with the `-p` flag. A CI system whose machines must all start alike calls for `--bare`. Work that lives inside a product you ship points to the Agent SDK. The recommended starting point is the cloud scheduled task, with the other three reserved for jobs that require more control.